A consultant works on a laptop in the office, on a phone at the airport, and inside spreadsheets and slides the rest of the day. His firm is an IDC customer, and he wants to know whether he must switch to a separate place each time he needs IDC's market figures through Claude. He does not have to. IDC Quanta, IDC's AI-powered technology intelligence platform, works wherever the customer already uses Claude. Anthropic's October 28, 2026 article on IDC names three examples: the Claude app on desktop and mobile, Cowork, and the Microsoft Office add-ins. The consultant can therefore put a market question to Claude from the desktop app at his desk, from the mobile app while travelling, or from an add-in while working in Microsoft Office.